**Balancing content quality against technical correctness**

An evaluation of Claude's generated code has to decide how much content quality should count relative to technical correctness. The model grader supplies the quality score, and the code grader supplies the syntax score that reflects correctness. If one of the two matters more for the use case, its weight can be raised. If they matter equally, the fitting method is a plain average of the two scores.